A Claude API integration whose sandbox version offers nothing but Python is on an older release of the code execution tool. The three current versions, starting with `code_execution_20250825`, give Claude Bash commands and file operations. Anthropic has documented how to migrate from the Python-only release to the latest one. The type string that identifies that older release is `code_execution_20250522`.